**Two language servers claiming one extension**

Each file extension in Claude Code is served by one LSP server. If two enabled servers both list `.go`, for instance, whichever was registered first takes the `.go` files and the second is left out for that extension. Packaging makes no difference: the competing servers may belong to one plugin or to two. Claude Code flags the conflict in `/plugin`, on the **Errors** tab, with this warning:

```text
LSP server "<name>" is not used for <ext> files
```